More than 100% time savings is possible in principle, Bradley Axen argued, since a whole team of agents can work on one person's behalf and accomplish more than that person alone. His company's nearer target was a 30% saving of employee time through AI in 2025, alongside a larger aim of having the pace of innovation, rather than delivery speed, be the only limit. The company is Block, where Axen is Principal Data and Machine Learning Engineer, as described in Anthropic's case study.